**Q: I assumed the Epilepsy Foundation's Sage assistant is basically the same as asking any chatbot about epilepsy. Am I wrong?**

According to David-Alexandre Jost, the Foundation's Chief Technology and Innovations Officer, yes. In a customer Q&A with Anthropic he said the difference is grounding. The Foundation decided early on to have authoritative content from the start, because frightened people searching for a cure or treatment land on forums and sites that nobody has checked. Nothing goes up on epilepsy.com until both the editorial board and the marketing team approve it. Jost said that approval process is exactly why the Claude-powered Sage could be grounded in that knowledge base, and that this grounding separates Sage from someone opening any AI chatbot and prompting it.